The `betas` parameter in the Claude API's Python SDK takes complete beta names, and the SDK sends them as the `anthropic-beta` header. A complete name includes its date, as in this request using the context editing beta:

```python
client = Anthropic()

response = client.beta.messages.create(
    model="claude-opus-5-6",
    max_tokens=1024,
    messages=[{"role": "user", "content": "Hello, Claude"}],
    betas=["context-management-2025-06-27"],
)
```

Copy the whole string from the feature's documentation. The date is not an optional label, and the API returns a `400` error for an invalid name.